Half a newsletter went out to a running club's members: Claude's tool call was cut off partway through the body text, yet the send function ran. The app streams with the Claude TypeScript SDK's beta tool runner on a release older than 0.121.0.

Schema validation does not protect against this, because a truncated tool input can still pass it. `@anthropic-ai/sdk` releases before 0.121.0 also run that turn's tools anyway. The safeguard is `stop_reason`, the field that says why a turn ended. Read it after `finalMessage()` on every turn. When the turn carries a tool call, stop on anything other than `tool_use` or `pause_turn`.

```typescript
for await (const messageStream of runner) {
  const message = await messageStream.finalMessage();
  const hasToolUse = message.content.some((b) => b.type === "tool_use");
  if (hasToolUse && message.stop_reason !== "tool_use" && message.stop_reason !== "pause_turn") {
    throw new Error(`stopped on ${message.stop_reason}`);
  }
}
```

If a retry loop surrounds this code, it should rethrow that error and not re-issue the turn.